Skills carried over from prior models have a mixed outlook on Claude Fable 5. A skill is a set of reusable instructions for an agent, and those developed for earlier models are often more prescriptive than Claude Fable 5 needs, which can degrade its output. On the other side, Claude Fable 5 does a good job of updating skills as it works, drawing on what the current task teaches it. Review older skills, and consider removing instructions where the default performance is better.